A smart-home voice assistant supports a large library of device controls. To save context space, its developer replaces the `tools` list on each turn with whichever controls seem relevant. Prompt caching then stops helping, because editing `tools` changes the very front of the prompt prefix and invalidates the entire cache.

The tool search tool, a server-side tool in the Claude API, avoids that conflict. Claude uses it to discover tools from a large library without having every definition loaded into its context window. The schemas that it discovers are appended to the request. They are not swapped in for what was already there, and so the prompt cache is preserved.

For this assistant, a request about the garage door can bring in the garage control's schema as an addition, while the cached prefix from earlier turns stays valid.